**Q: Pinning dependencies for our Claude Managed Agents sandbox image. What are the minimum versions for a worker that has only `ANTHROPIC_WORK_SECRET`?**

A self-hosted worker can run on the per-session work secret, with no environment key present, from these versions onward:

| Worker | Minimum version |
|---|---|
| `ant` CLI | 1.32.0 |
| Python SDK | 1.5.0 |
| TypeScript SDK | 0.125.0 |
| Go SDK | 1.72.0 |

Should the worker fail with an error that asks for the environment key, check two things: the version installed in the image, and whether `ANTHROPIC_WORK_SECRET` holds the item's `work.secret`. Don't fix it by injecting `ANTHROPIC_ENVIRONMENT_KEY`, since that key gives the container access to every session in the environment.